**Finance asked me to choose between the affordable Claude model and the smart one for our product. Both options hurt. Is it really either/or?**

It isn't. One application on Claude Platform can use more than one model. A multimodel strategy pairs a lower-cost Claude model with a frontier model, meaning a highly capable one, and arranges the work so that most tokens are billed at the lower rate.

That gives you a third option to show finance: the lower-cost model processes most of the tokens while the frontier model stays in the design. There are two common ways to arrange it. An executor can escalate hard decisions to an advisor, or an orchestrator can delegate bulk work to lower-cost workers. Test the combination on your real prompts and data, then weigh performance against cost.